# How to add a rule to a Claude Approvals policy file

These steps build a rule in `.claude/approvals.yml`, the file that tells Claude Approvals who has to approve a pull request.

1. **Check the file's frame.** The top level needs `version: 1`, with the number unquoted, and a `rules` list. `mode`, `nested`, `run`, and `locals` are optional. Put the new rule anywhere in the list, since rules can come in any order.
2. **Say why the rule exists.** Write `purpose` as one line of text.
3. **Name the files.** `paths` is a list of patterns for the changed files that the rule matches.
4. **Give the rule a job.** Include at least one of `verdict`, `advisory`, and `findings`. A `verdict` map sets what Claude does and who has to approve. An `advisory` list names classifiers to run without making a rule depend on their answers. A `findings` map sets who may close a classifier's finding.
5. **Add conditions if you need them.** `if` limits the rule to times when its condition is true, and it defaults to `true`. `override` is a list of other verdicts, each under its own condition.
6. **Consider the remaining keys.** `reuse`, a condition or a map, sets which earlier approvals and classifier answers still count after a push that changes the diff. `use` lists `"@name"` items, and the keys of those locals are copied into the rule.

```yaml
version: 1
rules:
  - purpose: "Source changes take two people, or one when Claude's review passes."
    paths: ["src/**"]
    verdict: { claude: comments, seats: 2 }
    override:
      - { if: "claude/code_review = pass", verdict: { claude: approves, seats: 1 } }
```